A developer who wants Anthropic's back end to reach an upstream MCP server by way of a self-run proxy cannot simply start using that capability on Claude Platform, because access has to be requested beforehand. The feature is called MCP tunnels, and its release stage is research preview. Access requests go through the form at https://claude.com/form/mcp-tunnels.